`calculateMeetingMetrics` is the per-meeting metrics example in the usage-reporting guide of the partner-built Zoom plugin for Claude. Given a meeting's participant records, it counts unique participants with a JavaScript Set keyed on `user_email`, using `name` when the email is missing. For each record it also subtracts `join_time` from `leave_time` and converts the difference to minutes.

```javascript
const uniqueParticipants = new Set(participants.map(p => p.user_email || p.name));

const durations = participants.map(p => {
  const join = new Date(p.join_time);
  const leave = new Date(p.leave_time);
  return (leave - join) / 1000 / 60; // minutes
});
```